**Why a Claude Code hook script can't open `/dev/tty`**

On macOS or Linux, a script that tries to open `/dev/tty` or write escape sequences straight to the Claude Code interface won't succeed when it runs as a hook, and neither will the programs it launches. The cause is how the process is started: it gets a session of its own, with no controlling terminal attached. Claude Code runs command hooks, its shell-command hook type, this way on those two platforms.